**Why an agent remembers the headline figure but not the appendix value**

Suppose a long-running research agent on the Claude API can still give an organism's median lifespan and compare two species, yet it can no longer produce one heterogeneity statistic from an appendix table it read earlier. That mix is typical after the earlier conversation has been condensed into a summary. Summaries tend to hold on to whatever is central to the task, such as noted figures, identities and the main comparisons, while peripheral details usually fail to make the cut. The feature that produces such summaries is compaction.